An engineer named Federica has finished a design and now has to write the contract terms and specifications that go with it. She wants help that follows the structure set out in the Italian decree and that deals with every priced item.

The Plintify plugin for Claude has a skill for this, named `capitolato`. Its subject is the capitolato speciale d'appalto, the special tender specifications, written the way a designer (progettista) writes it. According to the marketplace listing, it covers the schema di contratto, the contract schema, together with the capitolato in two parts of Allegato I.7, art. 32, of D.Lgs. 36/2023. It also takes in each item of the elenco prezzi, the price list. Federica therefore finds the legal reference, the two-part form and the item-by-item treatment in one skill.